**Cold-start steps: `Sandbox.create()`, `writeFiles()` and `npm install`**

`Sandbox.create()`, `writeFiles()` and `npm install` are the setup steps the webhook function performs when it starts a new Vercel Sandbox in the Vercel self-hosted sandbox quickstart (anthropics/claude-quickstarts). Together they take 15 to 25 seconds before the function responds. The runner, `runner/runner.mjs`, is started detached, so the function does not wait for the session to finish. The quickstart suggests one speed-up: bundle `runner/runner.mjs` with esbuild and upload the bundle, which removes about 10 seconds from cold start.